**If we get everyone to tag every chat, the untagged row in our cost report should vanish, right?**

Don't count on it. Some cost has no tag value even for a member who tags all of their work, so diligent tagging doesn't guarantee that the untagged amount reaches zero.

When you group a Usage and Cost Analytics API report by `tags.claude_apps[cost_code]`, which counts project tags together with chat and session tags, the response has one row for each tag value that has usage or cost. One more row holds the usage with no value. Build your chargeback process to handle that row. This kind of report is in beta for eligible Claude Enterprise organizations.